**Q: I write a lot of Azure and .NET code with Claude. Is there a way to point it at Microsoft's own docs?**

Yes. The Claude plugin marketplace lists a plugin called Microsoft Docs, which connects Claude directly to the official Microsoft documentation hosted on learn.microsoft.com. Through it, Claude can reach documentation, API references and code samples. Both of the technologies you mention are covered: the listing names Azure, .NET, Windows, Microsoft 365 and Power Platform, and says the coverage includes more beyond those. The plugin's listing is at https://claude.com/marketplace/plugins/microsoft-docs.